Detecting a failed key or bucket for an Enterprise Frontier Safeguards (EFS) customer calls for more than waiting on an email from Anthropic. Customers holding their own bucket can watch whether new objects continue to land in it, and the platform should request that they do. Once a failure is found, it is recovered like any other key or bucket failure. On Claude Platform, the platform can additionally subscribe to customer-owned storage events and encryption key events.